CodSpeed is a plugin listed in the Claude marketplace, at claude.com/marketplace/plugins/codspeed. The listing names CodSpeed as its maker, so the plugin and the company behind it share one name. In the listing's own words, CodSpeed is "the all-in-one performance testing toolkit." That description is the claim made on the marketplace page for the plugin.